**I assumed Claude's connector dashboard only gives one overall error rate, so I couldn't tell which of my tools is failing. Is that right?**

No, it goes further than a single figure. The health part of Claude's connector dashboard includes per-tool error breakdowns, so errors are shown for each tool in your connector. Alongside those breakdowns, it shows a health score, error rates and latency for the connector. Anthropic announced the dashboard on June 8, 2026, as a public beta, and it is provided for connectors that are published in the Claude connector directory. You will find it on the Submissions page.